**Runbook: restricting a Claude Platform workspace to US inference**

Two workspace settings control where model inference may run. `allowed_inference_geos` is the list of geos that the workspace can use, and `default_inference_geo` is the geo applied when a request omits the `inference_geo` parameter. The default must be one of the allowed geos, so a workspace that allows only `"us"` needs `"us"` as its default.

**Before the change.** Look for callers that send `inference_geo: "global"` explicitly. A request can override the default only with another allowed geo, and a geo outside the allowed list produces a 400 error. Those callers will fail once `"global"` is removed.

**Route A: Claude Console**

1. Open the Data residency page at `platform.claude.com/data-controls/residency`. If the **Data controls** page appears, go to its **Data residency** section.
2. Pick the workspace in the dropdown menu next to the **Data residency** heading.
3. Under **Inference geo**, set the **Allowed** dropdown menu and then the **Default** dropdown menu.
4. Click **Save**, and then **Confirm**.

Missing or disabled menus can mean that your role does not permit the change. In that case, ask an organization admin to make it.

**Route B: Admin API**

Place `allowed_inference_geos` and `default_inference_geo` inside the `data_residency` object. Use an Update Workspace request for an existing workspace, or a Create Workspace request for a new one. An update leaves any omitted field at its current value, so if the default is currently `"global"`, include the new default as well as the new allowed list.

**Exception.** On Claude Models on Google Cloud (Anthropic managed), these settings cannot be configured.